Should the credentials be handled by a person or by the deployment itself? A developer of greenhouse irrigation software asks this while preparing to connect a Claude agent to a valve-status MCP server on a private network.

MCP tunnels on Claude Platform (research preview) need a tunnel stack, the software run inside your network, and that stack has to authenticate to the Tunnels API. There are two choices:

- **Programmatic access**, the recommended one, uses Workload Identity Federation. The stack mints short-lived API tokens from your identity provider, fetches the tunnel token, and generates and registers a CA certificate automatically.
- **Manual** skips federation. You copy the tunnel token, generate and register a CA certificate, and give the stack the token and server certificate as secrets.

If the greenhouse team has no federation setup, manual is fully supported. The Helm and Docker Compose deploy guides both have a **Without programmatic access** tab.